# Troubleshooting: a Claude Code hook runs but its result has no effect

Hooks are shell commands that Claude Code runs at lifecycle events. These entries cover hooks that execute yet don't change what happens next.

**The hook failed with exit code 1, and the action went ahead.** On most events, a code besides 0 and 2 combined with no valid JSON output lets the action proceed. Exit 2 to block. Hooks whose failure blocks the action behave differently, for example one with `onFailure` set to `"block"`. Certain events, `WorktreeCreate` among them, follow exit code rules of their own.

**The `PreToolUse` hook exited 0, and a permission prompt still appeared.** Exit 0 reports no objection but grants nothing, so the tool call continues through the normal permission flow.

**Text from a `UserPromptSubmit` hook's JSON never reached Claude.** Check where `additionalContext` sits. At the top level of the JSON, Claude Code ignores it silently. It belongs inside `hookSpecificOutput`:

```json
{
  "hookSpecificOutput": {
    "hookEventName": "UserPromptSubmit",
    "additionalContext": "Current branch: release-42. Deploy freeze until Friday."
  }
}
```

**Decision JSON was copied from a hook on another event.** Events don't share one decision pattern, so compare the field with the event:

| Event | Decision field |
| :- | :- |
| `PreToolUse` | `hookSpecificOutput.permissionDecision` |
| `PermissionRequest` | `hookSpecificOutput.decision.behavior` |
| `PostToolUse`, `Stop` | top-level `decision: "block"` |

Hooks with `type: "prompt"`, which run a single-turn LLM evaluation instead of a shell command, handle output differently.